**Q: For how long can I look back at Security posture attestations in the Activity Feed, and does deleting a user's account wipe theirs?**

The Compliance API Activity Feed retains activities for 6 years. Activities about attestations (a person's recorded statements about Security posture controls in claude.ai) remain readable after the person leaves the organization or their account is deleted. That includes the recorded user ID and email address, which are personal data.

Deleting the whole organization doesn't remove these activities from the feed either. What changes is access: the deleted organization's own keys stop working. Reading takes a key that covers the organization and holds `read:compliance_activities` or `read:org_audit`.